**Caching `FRONTMATTER` when reading several settings**

`FRONTMATTER` is the bash variable in which plugin-dev's plugin-settings parsing guide stores the YAML block of a Claude Code plugin's `.claude/plugin-name.local.md` file. For performance, the guide recommends filling it once and extracting every field from the cached copy. It advises against re-parsing the file for each field.

```bash
# Parse once
FRONTMATTER=$(sed -n '/^---$/,/^---$/{ /^---$/d; p; }' "$FILE")

FIELD1=$(echo "$FRONTMATTER" | grep '^field1:' | sed 's/field1: *//')
FIELD2=$(echo "$FRONTMATTER" | grep '^field2:' | sed 's/field2: *//')
FIELD3=$(echo "$FRONTMATTER" | grep '^field3:' | sed 's/field3: *//')
```